Does a stalled job have to be thrown away? A developer of a wedding-seating planner asks this after a couple's request was picked up by the company's server and went quiet moments later. The session shows `idle` with a `requires_action` stop reason, and there is no error event.

The session can be retried. In Claude Managed Agents (beta), that pattern shortly after a self-hosted worker claims a session indicates that the worker could not mount a memory store and failed the work item. The worker log gives the reason: a missing per-session `secret`, an occupied store path, or an unwritable `/mnt/memory`.

Fix that cause on the host first, then send the session a `user.interrupt` event. The session's work goes back into the queue, and whichever worker claims it next attempts the mount again.